An energy trader's analytics team is reviewing a session in which Claude ran code to check a forecast. The transcript shows the code, but where the outcome should be there is only a bracketed note, and the developer suspects a broken export.

The export is working as designed. In Compliance API transcripts of local sessions (sessions on users' machines, for Claude Enterprise organizations), only the text portions of a tool result are returned. Non-text items inside it, such as the output of the code execution tool or web search results, are replaced by one `[N non-text item(s) not shown]` entry, and the `tool_result` block has `truncated` set to `true`.

The matching tool call is still there. Its `tool_use` block carries the code or the search query in `input`, a JSON-encoded string. The team can read what Claude ran, along with the assistant text that followed.